**Windows message loop: the most common issue in zoom-meeting-sdk-windows**

The zoom-meeting-sdk-windows skill, part of the partner-built Zoom plugin in Anthropic's knowledge-work-plugins repository, labels the Windows message loop the most common issue with the Zoom Windows Meeting SDK. It claims that 99% of "callbacks not firing" issues are caused by a missing loop. Its guide `troubleshooting/windows-message-loop.md` explains why the SDK requires a loop around this call, how to implement it correctly and how to diagnose callback problems:

```cpp
PeekMessage()
```